**I deleted a session from the agent view. Is it gone?**

*Oops. I was tidying up the agent view in Claude Code and removed a session from the list that I actually still need. Any way to get back to it?*

Type `/resume` in the agent view. Claude Code 2.1.212, released July 17, 2026, changed that command so that, when typed in the agent view, it opens a picker of past sessions. The picker includes sessions that were deleted from the list, which covers your case. Choose the one you want, and Claude Code resumes it as a background session. This behavior was described for `/resume` typed in the agent view specifically, so go there to run it.